**Q: We're adding a model picker to our chat UI so people can change Claude models mid-thread. The history text is identical, so the cached part carries over, doesn't it?**

It doesn't. A prompt cache entry on the Claude API is scoped to the model that wrote it. When the `model` value changes partway through a thread, the entire cache is invalidated: the tools, system prompt and message history can be byte-identical and the new model still can't read what the previous one cached. That first request after the switch processes the whole conversation uncached. If cache hits matter for your long threads, choose the model when the conversation starts and hold it fixed until the conversation ends.